With `prefix_diff.py`, a developer compares consecutive Claude API request bodies from one conversation. The script looks at the parts that the preserved-thinking check compares, which on models such as Claude Mythos 5.2 are the top-level `system` prompt, the set of `tools` and the messages before each `thinking` block. It reports any difference in the API's own vocabulary. A second use needs a codebase: the `--scan` option greps a repository for the usual culprits behind such edits. The script is dependency-free Python 3 and needs no credentials.